**4,096 characters, from February 16, 2027**

From February 16, 2027, 4,096 characters is the ceiling that decides whether a subagent in a Claude Code dynamic workflow can start in auto mode, the classifier-reviewed permission mode. Descriptions do not count toward the total. Exceeding the ceiling leaves the script with `null` as the call's result. The text being measured is the `schema` passed to `agent()`, the JSON shape that the subagent's output has to match.